**I'm a student with a part-time job and I just found the Goony plugin for Claude. Do I have to enter every study session into some form myself, or how does the schedule actually get made?**

You don't have to lay out the sessions yourself. According to Goony's Claude marketplace listing, you tell Claude what your week looks like, "the way you'd text a friend," and Goony, which is a weekly planner, builds the plan from that description. It adds your tasks and your fixed events, and it splits big assignments into study sessions. Those sessions are then fitted around classes, work shifts, the gym and plans with friends. For a student with a job, that means the shifts and classes you describe are what the study time gets arranged around.